Nothing in the anthropics/commerce-agents repository places an order, charges a card or changes a live listing. On the shopping side, `checkout` renders the cart and leaves the host application to complete it. On the merchant side, every write is staged and stays that way until a person approves it. Business rules, authorization and compliance are the responsibility of the deployment that uses the agents.